When a Slack channel has been approved for Claude, a Claude Enterprise organization can switch Claude on there through the beta Claude Tag API. The work is a channel setup with one value: `true` for the `enabled` setting, named `Enabled` in C# and Go. Doing this to a channel that was set up earlier is safe for the rest of its configuration, because its other settings stay as they were.